Databricks SQL date functions, as listed in the `sql-queries` skill of the data plugin in Anthropic's knowledge-work-plugins repository, begin with two calls for the present moment: `CURRENT_DATE()` and `CURRENT_TIMESTAMP()`. Date arithmetic uses three more functions, `DATE_ADD`, `ADD_MONTHS` and `DATEDIFF`. In `DATEDIFF` the end date is the first argument and the start date is the second.

```sql
-- Current date/time
CURRENT_DATE(), CURRENT_TIMESTAMP()

-- Date arithmetic
DATE_ADD(date_column, 7)
DATEDIFF(end_date, start_date)
ADD_MONTHS(date_column, 1)
```